**How to harden a Claude Enterprise MCP tunnel after installation**

An MCP tunnel links Anthropic to a proxy in your network, and the proxy forwards requests to MCP servers along routes. Work through these steps once the tunnel is installed.

1. **Revoke the setup token.** A tunnel has two kinds of token, a setup token and a connect token. Revoke the setup token when setup is finished, on a Helm install and on a Docker Compose install alike.

2. **Require OAuth on every MCP server.** Follow the [MCP authorization specification](https://modelcontextprotocol.io/specification/2025-11-25/basic/authorization). Then check whether OAuth sign-in also has to be set up through the tunnel.

3. **Restrict members on the server itself.** The tunnel does not authenticate to your MCP servers, and Claude can call a route on behalf of any member. If only some members should use a server, enforce that limit on the server.

4. **Inventory the paths on each routed port.** A route exposes every path on its internal host and port, so require authentication on each one. OAuth metadata, token and registration endpoints can remain open there. Move any other endpoint that must work without authentication, such as health, metrics or an MCP server with no sign-in, to a port that has no route.

5. **Choose the route scheme.** Traffic on an `http://` route is unencrypted from the proxy to the MCP server. If your network calls for encryption on that hop, switch to an `https://` route and supply the certificate authority (CA) setting that it needs in the proxy settings.